A company ships a Java desktop app for screenwriters, and customers leave old installs running for months. One developer remembers a previous vendor's library crashing in the field when the server began returning a value that the client had never seen. He proposes mapping every fixed-choice value from Claude onto his own closed list of constants.

The Anthropic Java SDK was designed with that failure in mind. It doesn't use plain Java `enum` classes, because they are not trivially forward compatible. If the Claude API were updated to respond with a new enum value, plain enums in the SDK could cause runtime exceptions.

Its enum-like classes, such as `Model` and `AnthropicBeta`, are open types. They have named constants like `Model.CLAUDE_OPUS_5`, and they can also be constructed from any string with `of(String)`. The screenwriting app can work with these SDK types directly.